**Q: I put my Claude Code hooks in their own JSON file inside the project, and `/hooks` shows nothing. Is there a step to register the file?**

There is no registration step, because the standalone file is the problem. A hook defined that way doesn't show up in `/hooks`, the Claude Code command that lists active hook configurations. Claude Code reads hooks from the `"hooks"` key of a settings file such as `settings.json`, and project and user configuration have no separate hooks file. Only plugins load a separate `hooks/hooks.json`. Move your definitions under the `"hooks"` key in `settings.json`, then run `/hooks` again to check that they're listed.